A restaurant reservation bot has a table-availability tool. On most turns a call is merely useful, but just before confirming a booking the app cannot proceed without it. Claude Fable 5.2 returns a 400 error for a forced `tool_choice`, so the developer has moved to `{type: "auto"}` and must decide where the written instruction belongs.

For ordinary turns, it goes in the `user` turn. For the confirmation step, where the application requires the call, it goes in a mid-conversation system message: a `role: "system"` message appended after the latest `user` turn. That message names the tool, says the call is required for this turn, and tells Claude to open its response with it. Earlier turns aren't edited, so their prompt cache hits and thinking blocks stay valid.

Mid-conversation system messages are available only on certain platforms, so the developer should confirm support first.